**I always thought MCP sampling was one prompt in, one answer out. Can the model call tools partway through?**

It can. In Model Context Protocol (MCP) Sampling, where a server requests a generation from the client's LLM, the server may add a `tools` array and an optional `toolChoice` configuration to its sampling request. The LLM can then call those designated tools, receive the results and continue the conversation, all within a single sampling request flow.

This works only when the client has declared the `sampling.tools` capability, and servers MUST NOT send tool-enabled sampling requests to a client that hasn't. Sampling is deprecated as of protocol version `2026-07-28`, so new implementations SHOULD NOT build on it.